**Q: I've got about eight reviews waiting for replies. If I use the review-reputation skill from Anthropic's Small Business plugin, I can just approve the whole stack of drafts in one go, right?**

No, the skill is written to avoid that. It tells Claude to show each drafted public response beside the review it answers and to get your yes on that particular draft before posting it. Approval happens one response at a time. The skill's gotchas file puts the reason this way: "a batch approval on eight public responses is how the wrong one goes live." Drafting all eight, posting them and showing you afterward is the file's example of the bad approach.